`claude-code-config/.claude/CLAUDE.md` is an example project file in Anthropic's GitHub repository anthropics/cwc-long-running-agents. Its title is "Long-running conventions for this project", and its header carries the notice "Copyright 2026 Anthropic PBC" with the license identifier Apache-2.0. The file sets conventions for a Claude Code agent whose work spans many sessions. Three of them are a handoff between sessions through a progress file named `PROGRESS.md`, working on one feature at a time, and "proof before passing", which means opening evidence before marking a test as passing.